**Briefing: MoSPI in the Claude marketplace**

MoSPI is a listing in the Claude marketplace, found at claude.com/marketplace/plugins/mospi, that carries the description "India's official statistics via natural language." Its purpose is to let a person reach the official statistics of India's government by using natural language. The listing page has an "Add to Claude" link for adding it to Claude.

*What the name stands for.* MoSPI is the abbreviation of the Ministry of Statistics and Programme Implementation, Government of India. The marketplace listing and the ministry therefore share a name.

*Where the data comes from.* The listing says that all of its data comes directly from that ministry, and it names the eSankhyiki portal as the route by which the data arrives.

*What does the connecting.* The component that links AI assistants to the data is MoSPI's MCP server. It connects them to India's national datasets.

*What the datasets cover.* The listing names nine subjects:

- GDP
- inflation
- employment
- industrial production
- higher education
- health
- energy
- environment
- trade

It closes that list with the words "and more," so these nine subjects are not the full extent of the coverage.